**Worked example: a "Marketing" custom role in Claude Enterprise**

An Owner of a Claude Enterprise organization is building a role for a marketing group whose members have their role set to "Custom." The team writes briefs, builds presentations, maintains a design system, and produces short clips. She opens Organization settings > Roles and works through the requests.

| Team request | Capability she turns on |
|---|---|
| Write briefs with Claude Docs | Docs |
| Build slide decks with Claude Slides | Slides |
| Create and edit design systems | Design systems |
| Make short motion pieces that play in place and export as video | Motion |
| Add Claude to meetings to take notes, create artifacts, and delegate tasks | Claude Meetings (beta) |
| Browse artifacts shared across the organization | Organization artifacts in Explore (beta) |

The Explore capability requires Artifacts, so she enables that as well. The team also holds calls with an outside agency. Adding Claude to those calls is covered by a separate capability, "Meetings with external guests," which she switches on too.

A sales group only reads marketing's output, so its role gets none of these capabilities. Sales members can still open the docs and decks shared with them, and they can open artifacts shared with them by link even though they can't browse Explore.

Capabilities are only part of the role. Admin permissions, connectors, and model access are set on the Permissions, Connectors, and Models tabs of the role editor, so she visits each tab before finishing.